**Live output that goes missing**

Omar, a DevOps engineer, has instructions that pull fresh command output into the prompt whenever he runs them in Claude Code. He trimmed the header until the file uploaded to claude.ai cleanly, yet in chat the live data never appears.

His skill relies on dynamic context injection, where the body of `SKILL.md` contains a shell command to run:

```markdown
Current changes: !`git diff`
```

This feature is one of Claude Code's extensions to the Agent Skills standard. Skill body features that are specific to Claude Code don't function in claude.ai chat or through the API. Limiting the frontmatter to the spec's six fields avoids the unexpected-key error, but it doesn't make such body features work.

Omar keeps this version for Claude Code. For claude.ai chat he writes a variant that asks the user to paste the diff.